A bakery's production-scheduling agent on Claude Mythos 5.1 overwrites an early order message when a customer changes a quantity. The developer needs to know what to watch for afterwards: a visible failure or something quieter.

Either is possible. Claude Mythos 5.1 has preserved thinking, under which the Claude API compares the conversation as sent with the record in each `thinking` block's `signature`. The overwritten order makes that comparison fail for every block after it. A failed check has two results:

- `drop_block`: the reasoning after the edit point is lost.
- `error`: the request fails.

Monitoring that looks only for failed requests therefore covers the `error` result and misses `drop_block`, so dropped blocks need tracking too. The agent avoids both results by leaving the original order in place and appending the new quantity as a later message.